Five seconds are added to Claude's wait between status checks when a Westlaw Deep Research run shows the same `percent_complete` value across two consecutive checks. The base wait is not a fixed number. It is read from each status response, in milliseconds, from the field `next_action_poll_backoff_ms`. Sleeping for that time and then polling again is the instruction for any run that has neither completed nor failed. This timing rule is written for Claude in the CoCounsel Legal plugin's `cocounsel-legal:deep-research` skill.